**Q: Cloned the Claude apps gateway AWS bundle. No `gateway.yaml` in it?**

You create it from the template. The `examples/gateway/aws` bundle in the `anthropics/claude-code` repository ships `gateway.yaml.example`, which is the gateway's configuration template. Its optional keys are included but commented out, so you can see what is available.

```bash
cp gateway.yaml.example gateway.yaml
```

Open the copy and replace every `REPLACE_ME` placeholder. Finish that before building, because the bundle's `Dockerfile` copies the filled-in `gateway.yaml` into the image and a later edit requires a rebuild under a new tag. The bundle is a working example to review and adapt, not a supported production deployment.